An unreachable server and an HTTP error status in the 4xx or 5xx range both end in a thrown exception in the Anthropic PHP SDK, and in each case the exception's class extends `Anthropic\Core\Exceptions\APIException`. Logging the reason behind a failed or timed-out connection to the Claude API takes one more step: call `getPrevious()` on the `APIConnectionException`, and check the result, because it is `null` when there is no underlying exception.

```php
use Anthropic\Core\Exceptions\APIConnectionException;
use Anthropic\Core\Exceptions\APIException;
use Anthropic\Messages\Model;

try {
    $message = $client->messages->create(
        maxTokens: 1024,
        messages: [['role' => 'user', 'content' => 'Hello, Claude']],
        model: Model::CLAUDE_OPUS_5_6,
    );
} catch (APIConnectionException $e) {
    $previous = $e->getPrevious();
    echo $previous === null ? 'No underlying exception' : get_class($previous);
} catch (APIException $e) {
    echo get_class($e);
}
```